**Q: I pasted a really long set of instructions into Claude Code and it told me my message got saved to a file. Did something break? Do I have to resend it?**

The notice you saw reads `Your message was too long to send to Claude in full, so it was saved to a file for Claude to read.` Claude Code could not pass the whole message along directly, so it put the text in a file that Claude can read.

The recommended step is a check on your side. Compare Claude's answer with your original message and confirm that it covers everything you asked for. If your message listed eight requirements, for example, verify that the reply addresses all eight.